The Team Chat standup bot with channel intelligence is the first Rivet scenario in the rivet-sdk skill of the partner-built Zoom plugin (anthropics/knowledge-work-plugins). It combines two Rivet modules, `ChatbotClient` and `TeamChatClient`. Authentication is split between them by purpose: the chatbot uses Client Credentials, while calls to the Team Chat APIs use either User OAuth or S2S (server-to-server) authentication.